**Claude Code before v2.1.287: context windows on Agent Platform**

Claude Code versions earlier than v2.1.287 gave the Fable models and Opus 4.7 and later a default context window of 200K tokens on Google Cloud's Agent Platform (formerly Vertex AI). Reaching the 1M token window on those versions took a `[1m]` suffix on the model ID. In newer versions, the same models run at 1M by default and need no suffix.